**Our Claude Enterprise groups sync from Okta. A new analyst joined, and I assumed I'd add her to the group inside Claude's Organization settings. Is that right?**

No, and it's a common mix-up. When groups sync, your identity provider (Okta in your case, though Microsoft Entra ID or an equivalent plays the same part) holds the group definitions and the membership. Claude Enterprise reads both through the identity sync. Add the analyst to the group in Okta.

Organization settings handles the other half: the permissions a group has. The split for synced groups is that who is in the group gets changed in the identity provider, and what the group is allowed to do gets changed in Organization settings.